The office manager of a small design agency sees a subscription charge related to the developers' Claude Code use and doesn't understand it. A developer suggests running `/doctor`, but that command is a checkup of the Claude Code setup, covering installation, settings, extensions and context usage.

Account, billing and subscription problems go to Anthropic support instead of through the Claude Code troubleshooting steps. The manager should open the article "How to get support" at https://support.claude.com/en/articles/9015913-how-to-get-support. It gives the steps for contacting support and says who can reach a human agent on each plan, so she can check what applies to the agency's plan before she gets in touch.